A calendar assistant's developer polishes one sentence in the description of the meeting-booking tool and deploys the change. New chats work, but conversations already in progress begin failing.

On Claude API models with preserved thinking, such as Claude Mythos 5.2 or Claude Haiku 5.5, the `tools` parameter comes before all of the thinking in a conversation. Adding, changing, or removing a tool there makes the existing thinking invalid, and a single reworded sentence in a description is enough. A deferred tool is the exception to this rule. A request with invalid thinking fails the prefix check and can get a 400 error.

The assistant should send the same `tools` on every request within a conversation. Running conversations keep the `tools` of their last successful request, and the polished description is used in new conversations.